On a train with patchy Wi-Fi, Yusuf, a freelance translator, finds that his Claude sign-in in Outlook has ended. He knows that signing out wipes his Outlook chats and fears that the dropped session did the same.

It did not. In Claude for M365, when a Claude account sign-in is revoked, expires, or ends on a network failure, no Claude for Outlook data is deleted at that moment. The data stays until one of two events happens. The first is a user signing out in Outlook, or in an Office app that shares its storage. The second is a different Claude account opening Claude for Outlook and selecting "Delete and continue".

The same holds for administrators: revoking a person's Claude sign-in does not by itself remove this data from the device.